# Briefing for Biostatisticians: Protocols Drafted Without a Calculated Sample Size

A draft produced with the clinical-trial-protocol skill from Anthropic's `anthropics/life-sciences` repository may carry an enrollment target that was never calculated. Step 4 of the skill describes two situations that lead there. One is a failure of the script `scripts/sample_size_calculator.py`. The other is a non-inferiority design, for which Claude is told to follow the failure steps and to show the sample-size-failure warning with the message "The calculator cannot size non-inferiority trials because it takes no non-inferiority margin."

**Where the number comes from.** The skill directs Claude to a pattern-based approach: it looks at similar trials from the Step 1 research and uses their enrollment numbers.

**How it is flagged.** Claude must add a prominent disclaimer. It states that the sample size calculation could not be performed, that the enrollment target rests on similar trials identified by NCT number, and that the target requires biostatistician review and validation.

**What happens to old results.** A copy of `waypoints/02_sample_size_calculation.json` may remain from an earlier run, and Claude is told not to use it. Wherever later instructions call for the calculation results or that file, the enrollment target from similar trials takes their place. Wherever they would report the calculation as completed or the file as created, Claude says that the calculation was not performed, and it sets `sample_size_calculated` to false.

**Effect on the draft.** Sections 8-11 follow the selected template's structure and regulatory requirements, adapted to the intervention and indication. They normally draw on the sample size results together with the intervention metadata, the Phase 1 clinical research summary and the existing protocol draft. In the fallback case, the similar-trial target stands in for the calculated results.